**Q: First fix in the Sentry autofix quickstart died with `mcp_authentication_failed_error`. Should I just keep redoing the Sentry login?**

No. In this `anthropics/claude-quickstarts` project, that error on the first fix, a credential validation of `invalid`, or 403s inside tool results all mean the Sentry organization is rejecting the user-bound MCP OAuth token, through SSO enforcement or a similar policy. An org-issued token would work, but it needs the header `Authorization: Sentry-Bearer`, and the Managed Agents vault can only send `Bearer`. The project's `CLAUDE.md` therefore tells Claude not to loop on `npm run sentry-login` and to show the user "Known limitations" in the README.